When reviewing an integration for HIPAA or zero data retention (ZDR) eligibility, look at the paths it calls. Claude Managed Agents (beta) is ineligible for HIPAA without exception, and it is ineligible for ZDR apart from self-hosted Managed Agents running under Legacy ZDR. The endpoints listed as applicable for that status are the ones for agents, sessions and environments:

```
/v1/agents
/v1/sessions
/v1/environments
```

An integration that uses any of these paths is subject to both limits.